While writing an AWS KMS key policy for Anthropic's customer-managed encryption keys (CMEK), you can list specific workspaces in it. The value to list is a UUID. If the value you copied begins with `wrkspc_`, you have the workspace ID, which is not what the policy uses. The UUID you need is the one Anthropic gives every workspace for encryption, called its compartment ID.